**Q: I had Claude Desktop minimized while Claude worked, and it never asked about the folder I'd moved. Did I miss my only chance?**

You didn't. On macOS 14 or later, the prompt to keep a renamed or moved folder connected doesn't appear while the Claude Desktop window is minimized. It's also held back when another folder prompt is already open.

Claude Desktop tries again the next time Claude needs the folder, once at least a minute has passed. Bring the window back up and answer any other folder prompt, so that neither condition blocks the next attempt. You can also connect the folder to the session from its new location.